In a multi-turn chat where the first model has already refused and a fallback model answered, the next turn risks another declined attempt and its cost. The Claude API offers a way around that within server-side fallback, its beta feature for retrying refusals on another model. Leave `fallbacks` in the request on each following turn. The first model is then bypassed and no charge arises for it, through the behavior called sticky routing.